Whether paralegals may use AI for first-draft work is the kind of judgment that stays with the attorney: in a draft AI usage policy it appears marked `[review]`, with no position recommended. Choices of vendor, tool or consequence are handled similarly, flagged `[review]` and accompanied by context about a typical decision, without saying what this user ought to choose. Both rules are among the don'ts that Anthropic's policy-starter skill, in the ai-governance-legal plugin on GitHub, gives Claude.